# Caching in the Model Context Protocol

Version 2026-07-28 of the Model Context Protocol (MCP) specification lets clients keep certain server responses and reuse them, which cuts down on unnecessary re-fetching. Caching does not replace change notifications, the messages a server pushes when its data changes. The two mechanisms are complementary and can run side by side.

## Which results are cacheable

A server MUST attach caching hints to any result with `resultType: "complete"` from these six operations:

- `server/discover`
- `tools/list`
- `prompts/list`
- `resources/list`
- `resources/templates/list`
- `resources/read`

Multi round-trip requests can produce interim results marked `resultType: "input_required"`. These are not cacheable, and they carry no hints.

## The two hints

The first hint, `ttlMs`, is a time-to-live. It is an integer number of milliseconds for which the client MAY regard the result as fresh, and its semantics are analogous to HTTP `Cache-Control: max-age`.

The second, `cacheScope`, takes the value `"public"` or `"private"` and controls who may cache the response. Its HTTP counterpart is `Cache-Control: public` versus `Cache-Control: private`.

## How an entry is identified

The key for a cached response combines the request method with the request parameters that affect the result. For `resources/read`, the `uri` is such a parameter, and for a paginated list request the `cursor` is. A client MUST NOT answer a request from cache when its method or parameters differ from those of the request that produced the stored response. A stored `prompts/list` result therefore cannot answer `tools/list`, and the contents read from one `uri` cannot stand in for another.